Tomas writes an inventory tool for a hotel group. It requests enforced settings for a list of organization IDs and marks an organization "deleted" whenever it gets a 404. The first entry it marks is the group's own parent organization.

His logic reads too much into the status. The Compliance API's effective organization settings endpoint (`GET /v1/compliance/organizations/{org_uuid}/settings`) accepts only an organization linked under the parent, never the parent itself. It also answers with an identical 404 Not Found in four cases: the organization is unknown, the ID isn't a valid UUID, the organization sits outside the parent's tree, or the parent lacks access to the endpoint. A 404 therefore says nothing about whether an organization exists.

Tomas drops the parent from his targets, takes linked organizations' `uuid` values from `GET /v1/compliance/organizations`, and stops treating 404 as deletion.